`client.beta.organization.claude_tag.bundles.list()` in the Python SDK lists an organization's Claude Tag Bundles, the named sets of access attached to Slack channels or workspaces. Iterating over the result fetches further pages automatically and yields each Bundle's ID, which begins with `capp_`. The companion method `retrieve` takes that ID and reads one Bundle. Both belong to the beta Claude Tag API for Claude Enterprise organizations.

```python
client = anthropic.Anthropic()

for bundle in client.beta.organization.claude_tag.bundles.list():
    print(f"{bundle.id}: {bundle.display_name}")

bundle = client.beta.organization.claude_tag.bundles.retrieve(
    "capp_011CZkZjLP1cWxj5EtMmdgbq"
)
print(bundle.display_name)
```